Priya runs IT for a manufacturer whose divisions each have their own Claude organization. Whenever she has to change company-wide sign-in or verify another email domain, she opens the admin settings of one division's organization, and she wants a home for these settings that belongs to the whole company.

Centralized management for Claude provides that home. It is available in beta on Enterprise plans and gives the parent organization, which represents the company, its own admin console at admin.claude.com. After enrollment, parent owners and admins manage single sign-on (SSO), directory sync (SCIM), verified domains and groups there, once for every organization. These controls already applied at the parent level, but they were managed from the admin settings of child organizations, the individual Claude organizations under the parent. Priya should plan before anyone starts setup, because enrollment can't be undone.